# Troubleshooting Questions About `/start` in Anthropic's Productivity Plugin

**Why didn't the dashboard appear in my browser?**
The plugin's `start` skill forbids Claude from using `open` or `xdg-open`. In Cowork, Anthropic's agentic desktop application, the agent runs in a VM, so shell open commands won't reach the user's browser. Claude says this instead: "Dashboard is ready at `dashboard.html`. Open it from your file browser to get started."

**Where did the new files in my folder come from?**
Claude creates missing pieces in the current working directory. If there is no `dashboard.html`, it copies one from `${CLAUDE_PLUGIN_ROOT}/skills/dashboard.html`. If there is no `TASKS.md` task list, it makes one with the standard template from the task-management skill.

**Why did Claude ask no setup questions this time?**
The memory bootstrap workflow, in which Claude learns workplace shorthand, is for the first run only. It starts after the dashboard step and only when `CLAUDE.md` (working memory) and `memory/` (the deep memory directory) don't exist yet. With memory already initialized, the skill just opens the dashboard.

**What should I run once everything is set up?**
When all the pieces were already initialized, Claude shows this message:

```
Dashboard open. Your tasks and memory are both loaded.
- /productivity:update to sync tasks and check memory
- /productivity:update --comprehensive for a deep scan of all activity
```

The plain command handles task syncing and a memory check, and the `--comprehensive` flag requests the deep scan.